During a dependency audit in early March 2026, a developer at a bike-sharing company found `claude-3-haiku-20240307` in the script that categorizes rider damage reports. The script still worked, and she had to decide whether it belonged on the list of things to fix soon.

It did belong there. That ID is Claude Haiku 3, and Anthropic had announced its deprecation on February 19, 2026, with retirement scheduled for April 20, 2026. The deprecation notice gave developers about two months to move, and the recommended destination was Claude Haiku 4.5.

Her task was to switch the damage-report script to Claude Haiku 4.5 before April 20, 2026. The retirement took place on that date, and all requests to `claude-3-haiku-20240307` returned an error from then on. Claude Haiku 3.5 was not an alternative on the Claude API, since it had been retired there on February 19, 2026.